**I'm brand new to vision features. Is there a beginner walkthrough from Anthropic that shows how to get a picture into Claude from Python? Some of my images are on disk and some are just links.**

Yes, look for the Claude Cookbook tutorial "Getting started - how to pass images into Claude," written by Alex Albert and published on March 3, 2024. It shows how to pass images to the Claude API for vision-based text analysis using the Anthropic Python SDK.

It handles both of your situations. The first example reads a local file, `sunset.jpeg`, converts it to base64 (a text encoding of binary data), and sends it with a prompt. The second starts from nothing but a URL, downloads the image with the `httpx` library, encodes it to base64 the same way, and sends it in an identical kind of image block.